An Enterprise Admin API key carrying `write:members` can sign out every member of a Claude Enterprise organization except its primary owner, using the beta request `POST /v1/organizations/users/{user_id}/sign_out`. Eligible targets include owners, members with the `membership_admin` role, and members whose custom roles include the permission to manage owners. Owners and the primary owner have the same ability through **Sign out everywhere** on the Members page. The role that counts is the one held in this organization, so being primary owner of a different organization gives no exemption.